Rafael, a student developer, wants his podcast club's Zoom calls to have a custom look. He has an empty JavaScript file and does not know what the first lines should be.

The quick start in the Immersive Experiences guide of the Zoom plugin for Claude, in Anthropic's `knowledge-work-plugins` repository, begins by importing `zoomSdk` from `@zoom/appssdk` and calling `zoomSdk.config()`:

```javascript
import zoomSdk from '@zoom/appssdk';

await zoomSdk.config({
  capabilities: [
    'runRenderingContext', 'closeRenderingContext',
    'drawParticipant', 'clearParticipant',
    'drawImage', 'clearImage',
    'getMeetingParticipants', 'onParticipantChange'
  ],
  version: '0.16'
});
```

The call sets `version: '0.16'` and lists eight capabilities. They include `drawParticipant` and `drawImage`, the two key Layers API methods that the guide gives for a podcast layout of 2-3 hosts with a custom background. After this configuration, the quick start goes on to start immersive mode and fetch the participants.